**I'm trying to test my MCP App in the side panel, and apparently I need the "unified Claude experience." My message box lets me pick Chat or Cowork, so I assume I've got it?**

That choice means the opposite. The unified Claude experience combines chat and Cowork, and an account whose message box offers a choice of **Chat** or **Cowork** doesn't have it. The distinction matters when you check whether your organization has the side panel, the area beside the conversation where Claude can show an MCP App on the web and in Claude Desktop. That check calls for opening an app that supports `fullscreen` in a conversation with the unified experience, then looking for the expand button above it.